**I'm new to building Agent Skills support. My agent just lets the model open `SKILL.md` with its normal file tool, so it sees all the YAML at the top. Is that a mistake?**

It isn't. What you've built is file-read activation, where the model loads the raw `SKILL.md` with its standard file-read tool, and seeing the whole file, YAML frontmatter included, is the natural result. Returning the full file is also a valid choice if you later add a dedicated activation tool such as `activate_skill`.

The frontmatter can even help, since it may carry fields that matter at activation time. The `compatibility` field is one example: it notes environment requirements, which could inform how the model carries out the skill's instructions.